Every new deployment of anthropics/riv2025-long-horizon-coding-agent-demo requires a hand-added inline policy, because the CDK stack omits ECR read permissions from the AgentCore execution role. The archived repository's LEARNINGS.md describes a fix that would generate them alongside the other policies. It allows `ecr:GetAuthorizationToken`, `ecr:BatchGetImage` and `ecr:GetDownloadUrlForLayer`, with this scope inside the policy statement:

```typescript
resources: ['*'],
```

The statement would be attached through `roles: [agentCoreRole]` and placed in the `agentCoreRoleName` block of `infrastructure/lib/claude-code-stack.ts`, as an `iam.Policy` named `AgentCoreECRPolicy`.